To make part of a Zoom meeting chat message bold, italic, underlined or struck through, a Windows app using the Zoom Meeting SDK passes a range of positions to one method per style. According to the Windows chat example in the partner-built Zoom plugin for Claude, bold comes from `SetBold(start, end)`, italic from `SetItalic(start, end)`, underline from `SetUnderline(start, end)` and strikethrough from `SetStrikethrough(start, end)`. These calls are made on the chat message builder, `IChatMsgInfoBuilder`.

```cpp
builder->SetContent(L"Check out this website for more info");
builder->SetItalic(10, 22);
IChatMsgInfo* msgInfo = builder->Build();
```